Auto mode in Claude in Chrome is a mode in which Claude may act without asking, and new chats often start in it. A user who wants more control, for instance while removing Google Drive files, switches to "Manual", labeled "Manually approve" in some menus, and chooses "Allow once" instead of allowing the whole site. Even then, one approval can still cover several steps.